`processed_at` decides which history events a Claude Managed Agents client handles during a reconnect. An event returned by `events.list()` without that timestamp is still queued, and the live stream sends it once it is processed. The history loop skips such an event before adding it to the set of seen IDs. In TypeScript, with `seenEventIds` as that set and `handle` as your event handler:

```ts
for await (const event of client.beta.sessions.events.list(session.id)) {
  if (!event.processed_at) continue
  seenEventIds.add(event.id)
  handle(event)
}
```